Halfway through linking Claude Code to his studio's in-house Bitbucket Data Center server, a game developer named Rafael is told he needs a token. Claude has already begun reviewing his change, and he can't tell whether to interrupt it.

He typed `/ship https://git.example.com/team/app`. The `/ship` command opens a pull request and reviews the change, and with a repository page's address it connects a self-hosted GitLab or Bitbucket Data Center server (Claude Code CLI v2.1.348 or later). The token request takes one of two forms:

- **A dialog asks for a token.** Rafael creates one and pastes it there.
- **`/ship` prints steps to create and save a token.** He follows them in another terminal, lets Claude's review finish, and then retypes the same `/ship` command, address included.

The saved token goes to the server's web API, so he should trust that server.